**Chapter excerpt: thinking and effort on the Claude API**

Two ideas on the Claude API are easy to blur together because both affect how much work goes into a reply. They describe different things.

*Thinking* is an activity. Before Claude answers, it can reason through the problem, and the developer picks how much of that reasoning is visible. *Effort* is a setting with a wider reach. It determines how many tokens Claude spends on the response as a whole. The frequency and depth of thinking fall inside that spend, but effort covers the entire response and is not a thinking-only control.

A third term, `adaptive`, belongs with thinking. It is a thinking type, and it should never be listed next to `high` as if it were an effort level. With adaptive thinking, the choice of whether to think is made by Claude, separately for each request.

Consider a tutoring app that asks Claude to check a student's algebra. Each line of the solution depends on the line before it, and this is where thinking pays off most: math, coding, analysis, and agent work all have answers that rest on a chain of steps. Suppose the app's feedback skips over a sign error and reads as shallow. The first thing to change is effort, which should go up. Steering the thinking through the prompt is the second move, tried after effort has been raised.

| Term | What it is |
|---|---|
| Thinking | Work done ahead of the answer |
| Effort | Token spend for the full response, thinking included |
| `adaptive` | A thinking type in which Claude decides per request |